Without any opt-in from the developer, a newly configured coordinator in the Claude Managed Agents beta can already start workflow runs, delegate to subagents, and hand work to agents of its own definition. Those abilities map to `workflows` (dynamic workflows), `subagents`, and the nested `subagents.inline_agents`. All three default to enabled when the agent's `multiagent` configuration uses the `multiagent_20261001` type, so they are worth reviewing before the first session starts.